The tag `[model knowledge — verify]` is the default status of every citation in `legal-clinic/references/plausibility-bands/IL.md`, the Illinois deadline plausibility-bands file of Anthropic's Claude for Law School Clinics plugin. It applies to each statute and court rule cited there. A citation loses that status only when it has been replaced with a source that a connector retrieved or that the clinic's supervisor provided.